**Designing the storage layer for a multi-customer product on Claude Haiku 5.5. We use several accounts. Anything to plan for when a chat is resumed?**

Plan to send each stored conversation back through the account that produced it. In practice, that means your conversation store has to remember which account generated each conversation, and your resume path has to select that account.

The reason is how Claude Haiku 5.5 treats thinking blocks, the content blocks holding its reasoning. They work only in the producing account or in an account linked to it. When a different account sends one, the API drops it before the model sees it. The Messages API request still succeeds, just without that reasoning. A service that serves several customers from one conversation store is a typical place for this to happen.